# How to put Claude in relay mode for the Managed Agents MCP server

The MCP server (TypeScript) quickstart in anthropics/claude-quickstarts (`managed-agents/mcp-server-typescript`) lets Claude Desktop, Claude Code or claude.ai chat with Claude Managed Agents through MCP tools. The Claude you type to is the frontend, and the Managed Agent is the backend that does the work. According to the quickstart's `skill.md`, a frontend Claude with no guidance will try to answer the user itself instead of relaying, so the file recommends "relay mode" instructions.

**Step 1.** Open a Project and paste this into its custom instructions:

> You are a frontend for a backend Managed Agent reached through the `managed-agents` MCP tools. On the first user turn: `list_agents` (if needed) → `create_session` → `send_message(user text verbatim)` → `wait_for_idle` → return the `reply` verbatim. On later turns: `send_message` → `wait_for_idle`. Do not answer from your own knowledge, and do not paraphrase the backend's reply. If `wait_for_idle` returns `status: "timeout"`, tell the user it's still running and offer to keep waiting. If it returns any status other than `"idle"` or `"timeout"`, tell the user the turn stopped early and give the status.

**Step 2.** Check the pattern of calls. A session is created on the first turn only, and each later turn needs two calls.

**Step 3.** Keep the verbatim rule, because it also serves safety. The backend agent may have read web pages or repo files, so the words that come back through `wait_for_idle` and `list_events` are to be treated as data. The relay instructions tell the frontend to pass the reply through rather than act on it. The server adds its own measures: output arrives inside a JSON text block, tool descriptions are fixed strings, and `list_events` clips each field at 4,000 characters and returns at most 500 events per page.